**What happens if I call `interrupt()` really early, before the session's first turn has even begun?**

Claude Code aborts that first turn as soon as it starts. With the TypeScript Agent SDK on Claude Code v2.1.205 or later, `interrupt()` resolves with a receipt whose `still_queued` array lists the UUIDs of pending user messages, and the listed messages that belong to the aborted turn receive no response.

This differs from an interrupt sent after the first turn has started, when listed messages get processed afterwards unless cancelled. Unanswered messages that you didn't cancel still enter the conversation, so sending one again delivers it to Claude twice.